Because a fenced code block appears in chat as raw monospace text, and the chat surface does render markdown tables, the 30/60/90-day forecast numbers go into a markdown table when Claude writes its chat summary. Wrapping those Expected, Low and High figures in a code fence is ruled out. The instruction comes from the delivery step of the cash-flow-snapshot skill, which Anthropic ships in its small-business plugin.